**I opened the product-management plugin from Anthropic's knowledge-work-plugins repo and keep seeing things like `~~project tracker`. What's with the double tildes?**

That is a placeholder. Files in the product-management plugin write `~~category` to stand for whatever tool you have connected in that category, so the text doesn't need to name one specific product. The placeholder `~~project tracker`, for example, might mean Linear for one team, Asana for another and Jira for a third. It can also mean any other tracker that has an MCP server. Read the double-tilde form as "the tool of this kind that the user connected," and the word or words after the tildes as the name of the category.